**`get_bearer_token_provider` with `AnthropicFoundry`**

`get_bearer_token_provider`, imported from `azure.identity`, builds the token provider that the Anthropic Python SDK's `AnthropicFoundry` client uses for Azure AD (Microsoft Entra) authentication. For Foundry it is called with two arguments: a `DefaultAzureCredential` instance, also from `azure.identity`, and the string `"https://ai.azure.com/.default"`. Its return value goes to the client as `azure_ad_token_provider`, together with the `resource` name.

```python
from anthropic import AnthropicFoundry
from azure.identity import DefaultAzureCredential
from azure.identity import get_bearer_token_provider

credential = DefaultAzureCredential()
token_provider = get_bearer_token_provider(
    credential,
    "https://ai.azure.com/.default"
)

client = AnthropicFoundry(
    azure_ad_token_provider=token_provider,
    resource="my-resource",
)
```